Captions for a history documentary stream into an editor's panel word by word from `claude-opus-5-5`. Midway through one caption another model took over, and the developer saw the second model's input count exceed the size of the prompt. She filed it as a double-counting bug.

The numbers are correct. Her app uses server-side fallback, the Claude API beta feature (header `server-side-fallback-2026-07-01`) that retries a refused request on another model. In a streamed response, the text that the first model wrote is counted in two places: once in that model's output tokens, and again in the fallback model's input tokens. Both figures appear in `usage.iterations`, under `output_tokens` on the first entry and `input_tokens` on the `fallback_message` entry. Her cost code should leave both as reported and price each entry at the rates of the model it names.